An operator who has just marked a customer's user profile in the Claude Console may notice a link to https://portal.anthropic.com and wonder whether a step remains. None does for that link. It points to the Verification Portal and can appear on adding or marking a profile, but it isn't needed for a customer whom the platform marked as eligible for Enterprise Frontier Safeguards (EFS). Nor does the platform generate or deliver an EFS verification link for that customer on Claude Platform.